**Troubleshooting: `model is not supported` when saving an agent**

**Applies to:** self-hosted Claude Managed Agents servers whose `inference.provider` setting is `anthropic` (the Claude API) or `bedrock` (Amazon Bedrock).

**Symptom:** You save an agent that names a model newer than your server's release, and the save fails with `model is not supported`.

**Meaning:** The server hasn't found the model. With these two providers it normally looks the model up in the provider's model list, so check whether it can read that list and whether the model appears under the expected ID.

**Cause 1: the server can't read the model list.**

- On `bedrock`, review the list permissions and the `inference.list_models` setting.
- On `anthropic`, see whether `ANTHROPIC_BASE_URL` names a gateway. Such a gateway might not serve the model list.
- On either provider, you can use the model without the list by adding a model entry for it to the server's settings.

**Cause 2: Amazon Bedrock lists the model under another ID.** One way this happens involves `model_id_prefix`: the model has no inference profile whose ID starts with the prefix you configured. The fix is to map the model ID.

**After the fix:** If you changed a server setting, restart your servers, then save the agent again.

The second cause belongs to Amazon Bedrock only. If your provider is `anthropic`, start with the question of whether the list is reachable through your base URL.